**Q: We estimate tokens locally with a formula tuned on Claude Opus 4.5 and use it to set output limits and compaction triggers. Can we reuse it for Claude Opus 5.6?**

Verify it first. The tokenizer change means identical text can take up to about 35 percent more tokens on Claude Opus 5.6 than on Claude Opus 4.6, 4.5 or 4.1, so a formula fitted to the older model may run low.

Check your client-side estimates against token counting, then add headroom in three places:

- `max_tokens` (`maxTokens` in Java and PHP, `MaxTokens` in C# and Go)
- compaction triggers
- cost estimates

The 35 percent figure is an approximate upper bound, so measure your own text.